The adaptive mode of extended thinking hands Claude the decision about when to think and how much, made dynamically. For Claude 4.6+ models it is the recommended mode. An Anthropic PHP SDK request selects it with `'type' => 'adaptive'` inside `thinking:`. In this call to Claude Opus 5.6, `$client` is an `Anthropic\Client`, and the `display` key opts in to summarized thinking text.

```php
$message = $client->messages->create(
    model: 'claude-opus-5-6',
    maxTokens: 16000,
    thinking: ['type' => 'adaptive', 'display' => 'summarized'],
    messages: [
        ['role' => 'user', 'content' => 'Solve: 27 * 453'],
    ],
);
```